A podcast production tool starts one container per agent job. After a deploy, the worker in each container fails with an error asking for the environment key, and the on-call developer is tempted to paste it in.

In a Claude Managed Agents self-hosted environment, that is the wrong fix. `ANTHROPIC_ENVIRONMENT_KEY` gives access to every session in the environment. A worker in a per-session container is meant to run only on `ANTHROPIC_WORK_SECRET`, the credential taken from the work item's `work.secret`.

Two things need checking instead. The first is the version in the container image, since running on the secret alone requires at least one of these:

| Worker | Minimum version |
|---|---|
| `ant` CLI | 1.32.0 |
| Python SDK | 1.5.0 |
| TypeScript SDK | 0.125.0 |
| Go SDK | 1.72.0 |

The second is the secret itself, which must reach the container. A script spawned by `ant beta:worker poll --on-work` has to read it from stdin.